**Q: I'm scripting against Claude Security. How do I authenticate, and will my token see every project in the org?**

Create a personal access token under Claude Security settings. The token acts as you, so it can see and change only what you can. A project that is hidden from you is hidden from your token too.

Within those permissions, the Claude Security API can:

- list and read projects and findings
- resolve and reopen findings
- create and manage projects and their repositories

That covers setup tasks as well as reporting, such as creating a project or changing its repositories from a script. Claude Security is in beta and available on Enterprise plans.